**Why the app can't show what happened on the sign-in page**

Ingrid manages a bookkeeping assistant. When its accounting server sends a user to an outside site to authorize access, she wants the assistant's activity panel to list what the user entered there. Her engineer says that the app never receives those details.

The engineer is describing URL mode elicitation in the Model Context Protocol (MCP), protocol version `2026-07-28`. In this mode, the server provides a URL for the user to open, and the client, the component of the app that connects to that server, learns only whether the user consented. The interaction itself stays between the user and the target site, and its data never passes through the client.

Ingrid's panel can therefore record that the user agreed to open the link, but nothing typed on the site. For ordinary, non-sensitive input that the client does collect, a server uses form mode.